**Describing a SQLite table to Claude**

In the Claude Cookbook's Python text-to-SQL example, Claude learns the table's structure from a short text description included in the prompt:

```
CREATE TABLE EMPLOYEES (
id INTEGER
name TEXT
department TEXT
salary INTEGER
)
```

That string is built from the database itself rather than typed by hand. Each line joins a column's name (index 1 of a result row) with its type (index 2), and the rows come from SQLite's `PRAGMA table_info` statement:

```python
schema = cursor.execute("PRAGMA table_info(employees)").fetchall()
schema_str = (
    "CREATE TABLE EMPLOYEES (\n" + "\n".join([f"{col[1]} {col[2]}" for col in schema]) + "\n)"
)
```